**Decision guide: agent teams or another way to parallelize in Claude Code**

Claude Code offers several ways to spread work out. Agent teams, which are experimental and disabled until you set `CLAUDE_CODE_EXPERIMENTAL_AGENT_TEAMS=1`, have a lead session coordinate teammates that message each other directly. The questions below show when a different feature fits better.

**Do the helpers need to coordinate with each other?** If they don't, use subagents. They spawn helper agents for research or verification within your session and are better for tasks that need no inter-agent coordination.

**Do you already run several sessions and want findings to travel between them?** An agent team can't span them, because each session has exactly one team scoped to it, with no sharing across sessions and no additional named teams. Cross-session messaging covers this need: it lets Claude pass findings between the sessions you run yourself.

**Do you want parallel sessions that you direct by hand?** Git worktrees let you run multiple Claude Code sessions yourself, without automated team coordination.

**Does parallel exploration add real value, with teammates sharing and challenging findings?** An agent team suits that work, for example in research, review, or debugging with competing hypotheses. It uses significantly more tokens than a single session.

**Is your terminal a constraint?** It affects the display mode of a team but doesn't rule a team out. The default in-process mode works in any terminal. Only split panes need tmux or iTerm2.